**Decision guide: which tear-sheet function fits the content**

The S&P Global plugin's tear-sheet skill (anthropics/financial-services) supplies five functions for building a Word document with the `docx` Node library, loaded through `require("docx")`. The kind of content determines which one to call.

**Company name and identifying fields.** Use `createHeaderBanner(companyName, leftFields, rightFields)`. Both field arguments are arrays of `{ label, value }` objects. They fill a borderless (`BorderStyle.NONE`), white, single-row table of full width, split into two 50% cells. Each object becomes a paragraph at size 18 with a bold label and a regular value.

**A section title.** Use `createSectionHeader(text)`.

**Rows and columns of data.** Use `createTable(headers, rows, options)`, passing a string array of headers and an array of string arrays for rows. Without options, the header row is D6E4F0 with black bold text and the type size is 17 (8.5pt). Passing `fontSize` changes the size. Passing `accentHeader` gives a 2E75B6 header with white text, which the skill specifies for M&A activity tables in the IB/M&A template.

**A list.** Use `createBulletList(items, style)`. Choose "synthesis" for earnings highlights, strategic fit, integration considerations and conversation starters; it is the default and uses a 360 DXA left indent with a 180 hanging indent. Choose "informational" for relationship entries, which get a 180 DXA left indent and nothing hanging. Either way, each item begins with "•", is set at size 18 and has spacing of 60 after it.

**Attribution and disclaimer.** Use `createFooter(date)`.

```javascript
createBulletList(items, "informational");
createTable(headers, rows, { accentHeader: true });
```